**I copied the Bedrock compaction example but want to try another Claude beta. Do I only change the string in `betas`?**

Change two things. A beta sent through Amazon Bedrock's InvokeModel API has a name and comes with its own request parameter. For compaction on demand, the beta that summarizes a conversation, these arguments to `client.beta.messages.create` in the Anthropic Python SDK go together:

```python
betas=["compact-2026-09-04"],
compaction={"type": "summarize"},
```

To use a different beta, replace `compact-2026-09-04` with that beta's name and swap the `compaction` parameter for the one that beta defines. The SDK places the name in the body's `anthropic_beta` array, where InvokeModel reads betas. Use the last major SDK version before API version `2026-10-21`, installed with `pip install -U "anthropic[bedrock]<2"`.